An entry as short as `{"type": "anthropic", "skill_id": "xlsx"}` is complete in the `skills` array of a Claude Managed Agents (beta) agent, and it resolves to `"latest"`. To select one particular version instead, supply its number. That option is open for both kinds of skill, those pre-built by Anthropic (`type` of `"anthropic"`) and those your organization created through the Skills API (`type` of `"custom"`). The field that takes the number is `version`, which is optional on either kind.